Priya, a grant writer at a nonprofit on Claude's Enterprise plan, heard that an admin would soon switch Cowork off for her role. One of her older tasks, a long back-and-forth about a funding proposal, had run on her laptop, and she started pasting the messages one by one into a text document.

A single command does that job. For a Cowork task that stayed on the computer, open it in Claude Desktop and type this in the task:

```
/export
```

The command saves a transcript. Timing matters for Priya: on Enterprise plans, earlier tasks that ran on a member's computer open read-only after an admin turns off Cowork for that role or organization. She should run `/export` before the change takes effect, while the task is still active.